**Will the advisor see the failing test output from ten steps back?**

*My Claude Haiku 4.5 agent calls the advisor with no arguments, which looks broken to me. How would the reviewer know what happened?*

An empty call is correct: `advisor()` has no parameters. In the Claude API's advisor tool (beta), the executor model's call automatically forwards the task along with every tool call and result, so that earlier test output is included. Anthropic's system prompt block for Haiku 4.5 on coding workloads explains this to the executor in its opening lines, presenting the advisor as a stronger reviewer:

```text
Consult a stronger reviewer who sees your full conversation transcript.

No parameters. When you call advisor(), your entire history (task, every tool call and result) is automatically forwarded. The advisor sees exactly what you've done.
```

The block is intended for predominantly coding or write-task workloads.